**`computer_20251124` on Amazon Bedrock and beyond it**

`computer_20251124` is an older, beta computer use tool that Amazon Bedrock still accepts for Claude Opus 5.5, Claude Sonnet 5.5, Claude Fable 5.2 and Claude Mythos 5.2. Elsewhere the rules tighten. On the Claude API and Google Cloud, Opus 5.5 and Sonnet 5.5 take only `computer_toolset_20260801`. Fable 5.2 and Mythos 5.2 reject `computer_20251124` everywhere outside Bedrock. The still older `computer_20250124` is rejected on every platform by Sonnet 5.5, Fable 5.2 and Mythos 5.2.